`client.beta.messages.create` in the Python SDK accepts a mid-conversation tool withdrawal (beta) when `betas` includes `inline-tools-2026-09-15`. Here `claude-opus-5-6` loses `get_weather` after the first user turn:

```python
client = anthropic.Anthropic()

response = client.beta.messages.create(
    model="claude-opus-5-6",
    max_tokens=1024,
    betas=["inline-tools-2026-09-15"],
    tools=[{
        "name": "get_weather",
        "description": "Get the current weather for a location.",
        "input_schema": {
            "type": "object",
            "properties": {
                "location": {"type": "string", "description": "City name"},
            },
            "required": ["location"],
        },
    }],
    messages=[
        {"role": "user", "content": "Say OK."},
        {
            "role": "system",
            "content": [{
                "type": "tool_removal",
                "tool": {"type": "tool_reference", "name": "get_weather"},
            }],
        },
    ],
)
```

The tool remains declared in `tools`, and the block refers to it by name. Earlier turns therefore stay byte-identical and the prompt cache still hits.